**I'm new to this. If I send a Claude API request with `compaction={"type": "summarize"}`, do I get a regular chat reply that happens to be a summary? And can I count on always getting one?**

No on both counts. A request with the `compaction` setting belongs to server-side compaction, a beta feature (header `compact-2026-09-04`) for replacing an agent's older messages with a summary. The API answers it with one compaction block in place of a normal reply. Inside that block is the summary, in plain text.

A summary doesn't come back every time, so your code should read the response's `stop_reason` before doing anything with the block. Only the value `"compaction"` tells you the block is ready to put in place of the old messages.